**Or use the AWS CLI** reveals the setup commands for linking an AWS account in Anthropic's Verification Portal, so you can send them to your cloud admin if that's another person. Commands can be forwarded for the other clouds as well. With Azure, include the directory (tenant) ID. The first Azure command goes to someone with a Microsoft Entra role such as Cloud Application Administrator, and a subscription owner runs the second.